An account executive at a medical device distributor learns that a customer's confidentiality agreement landed in the middle category during screening. With a meeting approaching, she wants to know whether this means a long negotiation.

The middle category in the `triage-nda` skill, from Anthropic's legal plugin, is YELLOW, or counsel review needed. It covers an NDA (non-disclosure agreement) that has one or more listed issues but is not fundamentally problematic. For these, the skill tells Claude to flag the specific issues for counsel review, and it notes that counsel can likely resolve them with minor redlines, or marked edits, in a single review pass.

The skill also has Claude include a brief summary of the issues so the reviewer can grasp the key points quickly. It gives 1-2 business days as the typical timeline for a YELLOW NDA.